**manage-client-service-request**

`manage-client-service-request` belongs to the Wealthbox plugin for Claude, a Claude marketplace listing of advisor workflows for Wealthbox CRM. The skill takes a client request and converts it into a Wealthbox service process that is tracked and has multiple steps. The process is informed by the complete client relationship.